**Q: ip-legal is the first of Anthropic's legal plugins that I'm installing. What happens to the answers I give about my company?**

They go into a profile shared across the claude-for-legal plugins. When no such profile exists yet, the ip-legal cold-start-interview skill (the plugin's setup interview) has Claude ask the company questions after the orientation and the choice between quick and full setup. Claude writes the answers to `~/.claude/plugins/config/claude-for-legal/company-profile.md`, following the template `references/company-profile-template.md` in the plugin root, and then continues with the plugin-specific questions. The scripted message to you is: "I've saved your company profile — the other legal plugins will read it and skip these questions."